**Once `/build-dashboard` has written the file, am I right that Claude also opens it and checks it?**

Yes, that is what the skill instructs. The last step of the `/build-dashboard` workflow, in the Data Analyst plugin from Anthropic's anthropics/knowledge-work-plugins repository, is called Save and Open, and it has four parts. Claude saves the dashboard as an HTML file with a descriptive name, for example `sales_dashboard.html`. It opens that file in the user's default browser. It confirms that the dashboard renders correctly. Finally, it provides instructions for updating the data or customizing the dashboard.